A funeral-home correspondence tool drafts short acknowledgment notes, long obituaries, and multi-step arrangements. Its developer has been adding "think carefully" or "answer immediately" to prompts, hoping to control whether Claude reasons first.

Claude Platform has a request setting for this: the `thinking` field of a Messages API request (`create.thinking` on `messages/create`). Its `type` takes one of four values:

- `"adaptive"` lets Claude determine whether to think and how much.
- `"disabled"` produces no thinking.
- `"between_tools"` skips up-front thinking, and progress updates come back with text.
- `"enabled"` is extended thinking, in which Claude thinks against a token budget. It is deprecated.

For work of mixed difficulty, `"adaptive"` fits because Claude makes the decision itself:

```json
{
  "thinking": {"type": "adaptive"}
}
```

Support differs by model. Claude Haiku 4.5 returns a 400 error for `"adaptive"`, for example, and only Claude Sonnet 5.5 accepts `"between_tools"`.